For a children's science newsletter, an editor named Ingrid queues dozens of questions to Claude at once. To set the tone, she has been gluing the sentence about acting as a friendly teacher onto the front of every question.

The Message Batches API, which processes Messages requests asynchronously in bulk, has a proper place for that instruction. A system prompt, the text that tells Claude what role to take, goes in the `system` field of a request's `params`, next to `model`, `max_tokens` and `messages`. It belongs to the individual request. In the Claude Cookbook example (October 8, 2024), only one of four requests in the batch carries it. With the Anthropic Python SDK:

```python
batch_requests = [
    {
        "custom_id": "system-prompt",
        "params": {
            "model": "claude-sonnet-5-5",
            "max_tokens": 1024,
            "system": "You are a helpful science teacher.",
            "messages": [{"role": "user", "content": "Explain gravity to a 5-year-old."}],
        },
    },
]
response = client.beta.messages.batches.create(requests=batch_requests)
```

Here `client` is `anthropic.Anthropic()`.